Who should you go to when a certificate authority (CA) on your Claude Enterprise MCP tunnel needs to be revoked? First collect a CA fingerprint from every install, which tells you whether any of them still depends on that CA. An install that does will fail its requests as soon as the revocation happens, and it recovers only when the CA is added again or replaced. With the fingerprints in hand (supplied by your Anthropic account team on a release before 3.0.0), ask an Owner or Primary Owner to revoke it.